**Q: My guess is that the preflight step in Anthropic's code-modernization plugin stops as soon as one check fails. Right?**

It does the opposite. The `modernize-preflight` command instructs Claude to run every check even when an early one fails, because the goal is one complete readiness report and not just the first error.

The command also gives its reason for existing: modernization runs that skip it fail late and confusingly. Without analysis tools, metrics silently degrade. Without a build toolchain, tests can't run. When half the source isn't in the tree, dependency maps come out wrong. The command has Claude tell you exactly what to fix before the other commands run into these problems.